**Seeing who has taken which training course**

Priya runs learning and development at a logistics firm on Claude Enterprise. Every month she emails staff to ask which Claude courses they have finished and types the replies into a spreadsheet.

The List Academy Enrollments endpoint of the Claude API replaces that survey. It returns the Academy Enrollments of the organization's members, and each enrollment shows one member's progress in one Claude Academy course:

```
GET /v1/organizations/academy/enrollments
```

Eligibility needs checking before any integration work starts. Only Claude Enterprise organizations can use the endpoint. Claude Platform (Claude Console) organizations cannot, and neither can organizations with HIPAA readiness enabled. Priya's firm has Claude Enterprise without that setting, so it qualifies. Her request authenticates with an Admin API key that has the `read:academy` scope.